A small web agency maintains sites for a dozen local shops, and its developer has begun creating a new agent for every client's codebase. In Claude Managed Agents (beta), a GitHub repository attaches to the session, not to the agent. Agents are persistent: create one during setup, store its ID and reuse it. Each session then mounts whichever repository the job concerns. With the PHP SDK:

```php
$session = $client->beta->sessions->create(
    agent: $agent->id,
    environmentID: $environment->id,
    asyncTools: ['type' => 'enabled'],
    vaultIDs: [$vault->id],
    resources: [
        [
            'type' => 'github_repository',
            'url' => 'https://github.com/org/repo',
            'mount_path' => '/workspace/repo',
            'authorization_token' => 'ghp_your_github_token',
        ],
    ],
);
```

The agent object holds `model`, `system` and `tools`. The session call brings together the agent, the environment, async tools, the vault that stores the GitHub MCP credential, and the repository. For the next client, the agency changes the entry in `resources`.